Drawing an architecture diagram for a warehouse-robot scheduling tool, an engineer wants to annotate each API path her service calls. The scheduling agent answers operators while long route computations run, and she is unsure which paths share the same data handling terms.

Her service uses async tools in Claude Managed Agents, a beta feature that lets the agent keep working while tool calls run. The data handling terms for it apply to three endpoints:

* `/v1/agents`
* `/v1/sessions`
* `/v1/environments`

One annotation serves all three. They are not eligible for HIPAA, a status that holds for every Managed Agents sub-feature. They are also not eligible for zero data retention (ZDR), apart from self-hosted Managed Agents under Legacy ZDR. She can add a note that sessions are stateful resources whose transcripts persist until someone deletes them.